Two components of a sports league's match-recap system call Claude through Claude Platform on AWS. One is a serverless function with no AWS credentials for the platform, triggered by a scheduler that holds them. The other is the scheduler itself. The developer was about to create one permanent key in the AWS Console and share it.

For the function, a short-term API key fits: a time-limited bearer token generated from AWS credentials. It is meant for cases where the process making API calls is separate from the process holding the credentials, such as a serverless function, an LLM gateway, or a tool that supports bearer tokens but not SigV4. The scheduler generates the token and hands it over.

For the scheduler's own calls, SigV4 request signing is usually simpler, since a process that can generate the token already has SigV4 credentials.